**I'm new to thinking models. When I build the next request, can I tidy up Claude's previous reply first, like keeping just the useful parts?**

Leave it as it came. On models with preserved thinking, such as Claude Opus 5.5, the first habit of an append-only integration (one that only adds to the end of a conversation) is to send each assistant turn back exactly as the Claude API returned it. That applies even to thinking blocks whose text is empty. They look disposable, but skipping them is one of the causes of failing the prefix check, the test the API runs on requests that send thinking blocks back. Keep the complete assistant turn and put it in `messages` unmodified.